**Q: I fat-fingered `allowedMcpServers` in our Claude Code managed settings. Can developers now add any MCP server they like?**

No, the opposite happens. When `allowedMcpServers` is present in a managed source but its value is invalid, Claude Code enforces it as an empty allowlist until you fix it, so none of the MCP servers that users add are admitted. Servers your organization delivers through `managedMcpServers` keep loading, and servers in `managed-mcp.json` load according to the rules for servers that skip the allowlist check.

If the list itself is readable and only one entry is bad, Claude Code strips that entry and enforces the valid subset. Run `claude doctor` on an affected machine to see each invalid entry with its source and field.